To cut down on token requests, a developer at a crop-advisory service suggests minting one token for the back end each morning and reusing it all day when talking to Anthropic's authorization server.

The token here is a client assertion, the JWT that an identity provider issues so a back end can prove that its requests to `auth.claude.com` come from its OAuth app. It is part of Linked billing, the beta Claude API feature that lets customers pay through their own Claude organization.

An all-day token carries a specific risk: anyone who intercepts a client assertion can use it until it expires. Its lifetime should be short and stay within the issuer's maximum lifetime, which is 1 hour by default. The service should have its identity provider issue short-lived assertions instead.